**Questions from an agent builder about tools and on-demand compaction**

These answers concern on-demand compaction, a beta Claude API feature (header `compact-2026-09-04`) in which an application asks Claude to condense a conversation into a summary.

*My agent defines several tools. Should I strip them from the summary request?*
Keep them. The request should carry the system prompt and tools that the rest of the conversation uses. On a model with preserved thinking, a mismatch invalidates the thinking in any turns you keep.

*Could Claude call one of those tools while it summarizes?*
No. The summarization call reads the tool definitions, but it never runs a tool. It takes its model, system prompt, tools and thinking settings from the request you sent.

*Does the summary request count as the agent's next turn?*
It stands apart from the conversation's turns. You submit the history in its current state with `"compaction": {"type": "summarize"}` and the beta header, and the API makes one summarizing pass over all the messages in that request.

*What if the agent has just asked for a tool?*
When the final `assistant` turn ends in a tool call, send the tool results for that turn before compacting. The API rejects the request otherwise.

*How does my agent loop tell this response from a normal one?*
Check `stop_reason`, which is `"compaction"`. The content is one block of type `compaction` and nothing more. There is no reply to display, and no thinking comes back with it, although the call uses your thinking settings.